**Before we upgrade the Anthropic Python SDK to v1.0: some of our calls pass Pydantic classes as `output_format`, and others pass plain dicts. Which ones need edits?**

Only the dict calls. In Python SDK v1.0 and later, handing a schema dictionary to `output_format={...}` raises a `TypeError`, so those schemas have to move to `output_config`.

The Pydantic calls can stay as they are. When you pass a model class as `output_format=Model` to `parse()` or `stream()`, the SDK sends it to the Claude API as `output_config`, the current home of structured output schemas. Those calls need no code change and no beta header, even though the API-level `output_format` field is deprecated and requires the `structured-outputs-2025-11-13` header.